**Is the permission policy a string or an object?**

*Can I write `"permission_policy": "always_ask"`? And where does it go?*

Write it as an object with a `type` field: `{"type": "always_ask"}`. In Claude Managed Agents (beta), permission policies live inside the agent's `tools` configuration, which you supply when you create the agent. To apply a policy to a toolset's tools, put it at `default_config.permission_policy` in that toolset's entry. In Python, one entry of `tools` looks like this:

```python
{
    "type": "agent_toolset_20260401",
    "default_config": {
        "permission_policy": {"type": "always_ask"},
    },
}
```

The `type` can be `auto` (the server allows, denies or asks), `always_ask` (each call waits for approval) or `always_allow` (no check). An `mcp_toolset` entry takes a policy in the same place.